**All requests rejected with 400, whatever they ask for**

When a 400 error meets all of your Safety Cases API calls rather than only the requests to read a flagged message, look at the basics that every call depends on. One is a switch: the Compliance API must be turned on. The other belongs to the individual request, which has to include a header each time, and that header is `anthropic-version`.